`oversize` is a `reason` value on the Compliance API endpoint GET `/v1/compliance/apps/sessions/local/{local_session_id}/messages`, which returns a local session's transcript. It appears on a message whose `provenance.type` is `content_unavailable`. The value means the message exceeds the server's per-message size bound even after per-block truncation, the shortening of individual content blocks. The message's `content` array is empty as a result.